Should the whole growing conversation be cached, or only chosen parts of the prompt? On Claude's Messages API, either goal starts with opting in, because prompt caching is something each request enables. For a multi-turn chat whose history keeps growing, one setting at the top level of the request body is enough:

```json
"cache_control": {"type": "ephemeral"}
```

For exact control over which content is cached, the marker goes on individual content blocks instead. Both placements use the same field, `cache_control`.